The Zoom plugin for Claude includes an error-code reference that lists these meeting errors for the Zoom Meeting SDK for Web:

- `3001` ERROR_NOT_EXIST, and its alternate `3610` MEETING_NOT_EXIST_ALT: the meeting does not exist; verify the meeting number.
- `3003` ERROR_NOT_HOST: the user is not the meeting host; use the host's ZAK token to start.
- `3005` ANOTHER_MEETING_RUNNING: leave the current meeting first.
- `3008` MEETING_NOT_START: wait for the host or use "join before host".
- `3009` BE_REMOVED: the removed user cannot rejoin and should contact the host.